# The shared tool library in agent-sdk-workshop

Anthropic's agent-sdk-workshop repository keeps its tools in one Python file, `02-breakouts/_shared/tool_library.py`. The library comes with 19 tools. When a project needs a capability that none of the 19 covers, the new tool is written in this same file.

The file is organized by category, and every category has three parts. A block opens with the tool functions, each marked with the Python Agent SDK's `@tool` decorator. A call to `create_sdk_mcp_server()` follows them. The third part sits apart from the block: an entry in the `TOOL_CATALOG` dict at the bottom of the file.

`create_sdk_mcp_server()` is the Agent SDK function that gathers `@tool` functions into a server. It is called with `name`, `version` and `tools`. A category that holds one Slack tool looks like this:

```python
notifications_server = create_sdk_mcp_server(
    name="notifications", version="1.0.0",
    tools=[send_slack_message],
)

TOOL_CATALOG = {
    ...
    "notifications": (
        notifications_server,
        ["mcp__notifications__send_slack_message"],
    ),
}
```

Here `send_slack_message` is a `@tool` function defined earlier in the block. The `tools` list holds the function itself, while the catalog refers to the tool by a string.

That string follows the convention `mcp__<category>__<tool_name>`, with two underscores between the parts. The middle part is the dict key under which the category appears in `TOOL_CATALOG`. Because the key above is `"notifications"`, the full name is `mcp__notifications__send_slack_message`. The same function filed under the `"knowledge"` key would be listed as `mcp__knowledge__send_slack_message`.